A lost shift, a medical bill or a rent increase often lies behind a trip to a pantry, and food alone does not fix such problems, according to Anthropic's case study. One Ohio food bank responds by linking households with housing, health and benefits support, aiming to shorten the time they depend on charitable food assistance. "Right food, right time, right place, right service" is how Nick Davis, Chief Innovation Officer of that food bank, Mid-Ohio Food Collective, summarized the aim.